**`workspace_member_limit_exceeded`**

`workspace_member_limit_exceeded` is an error code in the Claude platform's Workspaces API, returned with HTTP status 400. It means that the workspace has reached the member limit that Anthropic set for it. The accompanying details object has the type `WorkspaceMemberLimitExceededErrorDetails`, and the one field listed for it is the error code:

```
error_code: "workspace_member_limit_exceeded"
```